**Q: I'm new to the Anthropic TypeScript SDK, and our platform team asked whether it supports federated identity or OAuth. What should I tell them?**

Tell them it does. Version 0.93.0 of the Anthropic TypeScript SDK, released on 2026-05-04, added three authentication features to the client: Workload Identity Federation, interactive OAuth and auth profiles.

If they also ask about workspaces, the relevant release came one day later. Version 0.94.0 (2026-05-05) allowed the client to target a workspace for the OIDC (OpenID Connect) federation token exchange. So 0.93.0 is the minimum for federation, OAuth and profiles, and 0.94.0 is the minimum when the token exchange has to target a particular workspace.